To keep a file out of a pull request that Claude Code opens, set it aside first: run `git status`, then run `git stash push -u -- <file>` once per unwanted file. Unfinished commits belong on another branch. Restore each file with `git stash pop` after the watch, the stage where Claude keeps checking and fixing the pull request, is over. This cleanup is needed because all uncommitted changes, new files too, and any unpushed commits can be committed and pushed by `/ship`.